Twice now, an administrator at a translation agency has signed off on the Claude item about allowed invite domains, and twice the developer's scorecard has shown it with no pass or fail. The developer suspects a caching bug.

The scorecard is correct. Security posture, the claude.ai page that compares settings with Anthropic's recommended controls, gives that control the result `descriptive`, meaning not rated. A control with this result stays unrated even when someone adds an attestation, which is a person's recorded statement about it.

Three groups receive `descriptive`: information-only controls, which have no recommended value (`allowed_invite_domains` is one), controls that do not apply, and controls that could not be read. Showing these in a neutral style and leaving them out of pass-or-fail counts matches their meaning. The value alone does not tell the developer which of the three groups a control is in.